A build job finishes a plugin release, sends it to the Claude Enterprise Plugins API, and receives `400`. If the `error_code` is `cmek_key_network_blocked` or `cmek_key_disabled`, the organization's customer-managed encryption key is unavailable, and publishing stays blocked until the key is restored. The job may see `503` during the same period. The blocked calls are the plugin create and the version create:

```
POST /v1/organizations/plugins
POST /v1/organizations/plugins/{plugin_id}/versions
```